An IT manager named Rafael sits on the committee introducing Claude at his college. At the last meeting, a chemistry professor, a student government representative, and a postdoctoral researcher each asked where they could learn more. Rafael assumed he would need to hunt down separate material for every group, plus something for his own rollout team.

One Claude Academy collection addresses all of them. Claude for higher education is intended for four audiences: faculty, students, researchers, and the teams bringing Claude to their institution. The professor, the student, and the postdoc each match one of the first three, and Rafael's committee is the fourth. He can send everyone to https://academy.claude.com/collections/higher-education, where the collection offers courses, guides, and workflows for building AI fluency across a campus.